Crediting Claude while keeping an agent's current name is possible for partners that integrate Claude Managed Agents, now in beta. The agent's name goes first and the attribution follows it, so a gardening assistant known as Sprout would be presented as "Sprout Powered by Claude". This option applies when the partner has an existing agent name. Anthropic's branding guidelines write the allowed pattern as "{YourAgentName} Powered by Claude".